A core facility director reads the announcement of another new model, looks at its published scores, and cannot tell whether it would handle his group's tasks any better. The Claude Academy course AI Fluency for Scientists (beta) makes the same observation: new models arrive often, and public scores say little about your own work. Its part titled "Set benchmarks for the progress that matters to you" gives him a repeatable way to measure whether AI is improving at the tasks he cares about. He builds his own benchmark, so that at the next release he can tell in minutes whether the model is better at his work. The course also has him decide in advance what he will do when it is.